Kenji keeps the inventory of software integrations at a hotel group. The marketing team has asked to connect its online discussion tracking to Claude, and he needs to record exactly which named functions come with the connection.

The Brand24 app for Claude, a social listening app listed in the Claude marketplace under the tagline "Analyze online discussions", provides four tools:

```
brand24_account_events
brand24_project_stats
brand24_project_sources
brand24_topics_overview
```

Each name starts with the prefix `brand24_`. Two of the four, `brand24_project_stats` and `brand24_project_sources`, carry the word "project", while `brand24_account_events` and `brand24_topics_overview` complete the set. Kenji can copy these four identifiers into his inventory as the tools that the Brand24 listing shows. The marketing team itself uses the app by asking Claude questions about the brand, competitors or campaigns, with answers based on its Brand24 data.